A translator at a localization studio forwards a screenshot: her request to Claude was refused, and the notice names the rule she hit, then tells her to contact her administrators. The developer wrote the first half but cannot find the second anywhere in his code.

The studio runs Inference hooks, a Claude Enterprise feature that lets its AI security server deny governed prompts. The blocked-by-policy message is assembled from two pieces in a fixed order. First comes the reason for this particular request, taken from the `deny_reason` field of the server's verdict. After it comes a standing message that administrators configure.

The studio never set one, so a built-in default appeared, directing users to contact the administrators. To point translators somewhere specific, administrators configure a standing message, such as who to contact or where to request an exception.